The Rally MCP plugin, found in the Claude marketplace as rally-mcp, has interview tools that include `get_interview`, `get_interview_brief`, `add_interview_guest`, `change_interview_host` and `cancel_interview`. Its tool list also contains `get_my_availability` and `get_current_user`. Managing interview sessions is one of the capabilities that the listing names for Rally's MCP server.